Some Claude Platform functionality can be tried early, while it is still experimental or newly added to a model and has not yet become part of the standard API. A developer reaches it by attaching a beta header to the request. For instance, someone who wants thinking in kept turns to hold after the API compacts a conversation, on a supported model such as Claude Opus 5.5, uses the Messages API beta that `compact-2026-09-04` unlocks.